A consultant has been brought in to review a SingleStore database that someone else designed. Nobody left documentation, and before her first meeting she wants an overview of the structure, including which keys and indexes were chosen.

A slash command in the SingleStore plugin for Claude Code produces that overview:

```
/singlestore-explore
```

The `/singlestore-explore` command summarizes a database schema, meaning the database's structure, together with its shard keys, sort keys and indexes. Schema exploration is one of the four things named in the plugin's description, alongside hosted MCP, read-only Starter queries and local Docker helpers.

If the consultant wants background on what the summary shows, the same plugin includes the `singlestore-knowledge` skill, whose topics include shard and sort keys and indexes. SingleStore makes the plugin.